**What does "(local mode)" actually refer to in Claude's HIPAA setup?**

*Question:* I see "Claude Code (local mode)" and "Cowork (local mode)" in the HIPAA material for Claude Enterprise. What counts as local?

In the HIPAA configuration, "(local mode)" describes a local session, as opposed to a session that runs in the cloud. A local session runs in one of three places: Claude Code in the terminal, Claude Code in the Code tab of Claude Desktop, or Cowork in Claude Desktop. A member working in Cowork inside Claude Desktop in a local session is therefore in Cowork (local mode). The Claude Code extensions for VS Code and JetBrains are not among these three places and aren't part of (local mode).